`stop_reason: "schema_enforcement_failed"` on a Claude API response reports that the output never matched the schema the developer supplied. Two actions follow from it: discard the output, and execute no tools. A TypeScript handler can enforce both by exiting before any content is processed.

```typescript
if (response.stop_reason === "schema_enforcement_failed") {
  // Discard response.content and run no tools
  throw new Error("Output never matched the schema");
}
```